Speed, cost and capability pull against each other in a Claude Opus 4.8 application, and one Claude API control lets you pick the trade: the effort parameter. A team shipping a coding agent would take `xhigh` as its starting level. A team whose results depend on the model's intelligence should, in most cases, go no lower than `high`. From those starting points, experiments with other effort levels refine how many tokens are spent and how much intelligence is gained.